# Decision Guide: Choosing a Usage Report Endpoint in the Claude API

An organization that wants usage figures from the Claude API's beta Usage Report has two endpoints to choose from. The questions below lead to the right one.

**Do you want to know how your developers use Claude Code?**

Call Get Claude Code Usage Report:

```
GET /v1/organizations/usage_report/claude_code
```

It retrieves usage metrics for Claude Code users, aggregated daily. The API reference gives two uses for this data: analyzing developer productivity and building custom dashboards. An engineering manager who wants an in-house dashboard of daily Claude Code activity would start here.

**Do you want to know how much your organization uses the Messages API?**

Call Get Messages Usage Report:

```
GET /v1/organizations/usage_report/messages
```

The response is a report of the organization's Messages API usage, aggregated into time buckets, that is, grouped by intervals of time. Before building on this endpoint, note that the API reference marks it as [Legacy]. Its description reads: "[Legacy] Get a report of your organization's Messages API usage, aggregated into time buckets."

**Do you want both views?**

Messages API usage and Claude Code user metrics are described under separate endpoints, so a team that tracks both would call each path. Both belong to the beta organization APIs, and only the Messages endpoint has the [Legacy] tag in its description.